The write tool settings of Claude's Microsoft 365 connector decide whether Claude can send, create, or update content in a member's Microsoft 365 account. On Team and Enterprise plans, an admin opens Organization settings > Connectors, finds "Microsoft 365," and picks one of three values for each write tool: Always allow, Needs approval, or Blocked. Each change applies as soon as it is saved. Enterprise plans have an extra option, which is to use custom roles so that only a subset of users gets the write tools.